**We put today's date at the top of our Claude API prompt, above a long product manual, and caching doesn't seem to speed anything up. Is prompt caching overrated?**

The ordering is the likely culprit. Anything dynamic placed above the cache breakpoint, the point that marks the end of the cached prefix, reads cold. Move the manual and other static content first and put the date below the breakpoint. For a long prompt read again on every call, caching arranged this way is the first latency lever. After that, trim or defer input the task doesn't use. Also check the prompt's actual length: on a short prompt, the gain in seconds can be too small to see even where the cost saving is large.